The Founder stage at Code with Claude: Extended Tokyo (11 June 2026) was billed as a track featuring founders and technical leaders from startups built on Claude. They were to walk through the bets they made, the road from prototype to first revenue, and the judgement calls they had made. Anthropic framed the track with this claim: "When anyone can build, the founder's edge is knowing what to build and sticking with it."